**Q: I have two MCP servers in Claude Code, `reports` and `reports__v2`. I added `mcp__reports` to my deny list to shut off the old one, and the new one stopped working as well. Is there a way to block only `reports`?**

That overlap is expected. As a deny or ask rule, `mcp__reports` also covers every tool of the server named `reports__v2`, and so does `mcp__reports__v2`.

You have two ways to cover `reports` alone. One is to write a separate rule for each of its tools in the `mcp__reports__<tool>` form. The other is to rename one of the two servers.

This reach applies to deny and ask rules only. As allow rules, those two names don't match the tools of `reports__v2`; allowing that server takes `mcp__reports__v2__*`.